**Q: I came across something called Aqua while browsing Claude plugins. What is it, and is the name short for anything?**

The name is an acronym: AQUA stands for AI-powered Quality & Unified Application Engineering. Aqua is a plugin listed in the Claude plugin marketplace, and its listing describes it as a staged workflow that ends in shipped features. There are two possible starting points. One is a new project that exists only as an idea, and the other is a codebase that has already been written. From either start, the AQUA workflow moves the project through a sequence of stages until features are built and shipped.